**`/effort` and `effort` frontmatter in Claude Code**

The `/effort` slash command, added in Claude Code 2.1.76 (March 14, 2026), sets the model effort level. Version 2.1.80 (March 19, 2026) built on it in two ways. Skills and slash commands gained an `effort` frontmatter key, which overrides the model effort level when that skill or command is invoked. In addition, `/effort` began showing what the auto setting currently resolves to, matching the status bar indicator.

```
/effort
```